The monthly estimate for a brewery's inventory assistant keeps landing below actual usage. The assistant runs on `claude-sonnet-5-6`, edits stock-count scripts, and also runs shell commands to test them. Its developer budgeted overhead only for file editing.

That is the gap. The text editor tool can be used alongside other Claude tools, such as the bash tool for shell commands, but the additional token usage of every tool in the request has to be counted. The text editor tool's own share for `text_editor_20250728` is 974 additional input tokens on Claude 4.7 and later models and Claude Mythos Preview (745 on Claude 4.6 and earlier models), and that figure covers only that one tool.

To repair the estimate, the developer lists each entry in the Messages API request's `tools` array and adds each tool's overhead to the base tokens. Anthropic's Tool use pricing page has further detail.